To see from Terraform which permissions a role-based access control (RBAC) role has in an Anthropic organization, you need that role's ID. You pass the ID as the String argument `rbac_role_id`, the only argument that must be set. The block that accepts it is the data source `anthropic_beta_rbac_role_permissions`, part of Anthropic's public beta Terraform provider, `anthropics/anthropic`.

```hcl
data "anthropic_beta_rbac_role_permissions" "role" {
  rbac_role_id = var.role_id
}
```